**Side by side: a solo developer and an enterprise team start on the Claude API**

Nadia builds a recipe app alone. Oren leads a platform group that is assessing the Claude API for a large logistics company. Both create accounts on the same morning, and both find the same thing: a new Claude API account includes no free credits. Their paths differ from there.

| | Nadia (standard account) | Oren (enterprise evaluation) |
| --- | --- | --- |
| First move | Claim plan credits or buy credits in the Claude Console | Ask Anthropic sales about a trial |
| How payment works | Major credit card | Invoicing or another method, by arrangement |
| Further pricing questions | support@anthropic.com | support@anthropic.com |

Nadia subscribes to Claude Max. Max is one of three plans, along with Claude Ultra and Claude Team, that include API credits every month. She claims those credits and begins without making a purchase. Had she held none of these plans, she would have bought credits in the Claude Console instead, paying with a major credit card as standard accounts do.

Oren's route runs through people rather than a checkout page. Because he is evaluating the API for enterprise use, he contacts sales to discuss a trial. His finance colleagues prefer invoices to cards, and as an enterprise customer the company can arrange invoicing or a different payment method.

Between them, the two cases cover the three ways to get started with the Claude API: purchasing credits, claiming the monthly credits of a Max, Ultra, or Team plan, and approaching sales about an enterprise trial.